Claude Code is where a custom Claude artifact can become software that you run yourself. Start by asking Claude for the artifact's code, then build the full version in Claude Code. This is one of two ways to use an artifact outside Claude; the other is exporting it as an HTML file, in which the parts that save entries, use Claude or use connected tools no longer work.